**Decision guide: diagnosing an LLM vulnerability scanning pipeline**

The remedies below come from Anthropic's guide "Using LLMs to secure source code" (May 27, 2026), which covers working with Claude Opus.

**If real vulnerabilities seem to be missing from the results,** check whether the discovery agent is also verifying its own work. Discovery should maximize recall, reporting even unlikely candidates, and verification should supply precision by excluding what is not exploitable. Anthropic found that discovery agents asked to do both filtered out true positives that a separate verification step would have confirmed.

**If too many unexploitable findings survive one verification pass,** try multiple independent verifiers and take the majority vote. They can approach a finding from different angles or use different models. Also consider a separate judge to settle the result between the discovery agent and the verification agent.

**If severities look inflated,** the cause may be insufficient context, and the guide names two gaps. A model may not know which inputs an attacker controls: a SQL injection is critical when an unauthenticated request triggers it, but a non-issue when only an admin-only config file does. A model may also be unable to see compensating controls, such as an upstream WAF or authentication, from source code alone. The solution is to provide a threat model during triage that says which vulnerability types matter in your system. Clarifying that "we trust authenticated clients" can simplify or remove a whole class of criticals. One team curbed overconfidence by handing its triage agent the discovery agent's threat model.

**If the output is a raw dump,** try the `triage` skill in the guide's accompanying repo. It handles both verification and triage, with multi-vote verification per finding, deduplication across runs and re-ranking by derived exploitability. The result is a short, ranked, owned list.